**Worked Example: A Report Workflow on Tines 3B**

This hypothetical example follows one team through Tines 3B, an enterprise AI platform powered by Claude, using the capabilities that the product's Claude Marketplace listing describes.

**Stage 1: Build.** The team wants to automate a report that it prepares regularly. It turns the idea into a workflow with Claude. According to the listing, teams can create applications, agents and workflows this way without having to assemble and manage the infrastructure underneath.

**Stage 2: Connect.** A report needs inputs, so the team connects Claude to the systems and data that it relies on. Preparing reports is one of the uses that the listing names for such connections, along with investigating threats and processing requests.

**Stage 3: Run.** The workflow is deployed. Tines 3B runs software with isolated execution and secure handling of credentials.

**Stage 4: Investigate.** Suppose that a run fails. The team turns to execution history to look into what went wrong.

**Stage 5: Propose a change.** The team uses Autofix and Autotune, the Tines 3B features that propose repairs and improvements for review, to get a suggested change.

**Stage 6: Review.** The suggestion does not go straight into the live workflow. Tines 3B keeps proposed changes separate from production until they are reviewed and approved.